**HIPAA status of message threads**

Message threads, the beta Claude Platform feature used by adding `thread` to a `/v1/messages` request, are not HIPAA eligible. A thread keeps a conversation on the server briefly so later turns send only new messages. Organizations that have HIPAA readiness enabled can't use threads. The `hipaa` value in `error.details.unsupported`, on a 400 error with code `thread_unsupported_request`, identifies that condition.